# One meeting told through Zoom WebSocket events

The sample payloads in the WebSockets event reference of the partner-built Zoom plugin (in Anthropic's knowledge-work-plugins repository) use the same meeting ID, `1234567890`, and several give the topic "Weekly Team Sync". Their timestamps can be read in order. In each event, `payload.object` is the part that holds event-specific data.

**Before the meeting: `meeting.created`.** This event fires when a meeting is scheduled. The sample object holds `id`, `uuid`, `host_id`, `topic`, `type`, `start_time`, `duration` and `timezone`, with a `duration` of 60.

**10:00:00Z on 2024-01-25: `meeting.started`.** The beginning of a meeting triggers it. Its sample has `id`, `uuid`, `host_id`, `topic`, `type`, `start_time` and `timezone`.

**10:01:00Z: `recording.started`.** Cloud recording starting sets off this event. The sample reports `id`, `uuid`, `host_id`, `topic`, `start_time` and `recording_start`, the last of which holds this time.

**10:02:00Z: `meeting.participant_joined`.** A participant has joined. A `participant` object nested in `payload.object` gives `id`, `user_id`, `user_name`, `email` and `join_time`; the sample person is John Doe.

**10:15:00Z: `meeting.sharing_started`.** Screen sharing begins. The sample names the `participant` by `id` and `user_name` and adds `sharing_details`, made of `content` (here `"screen"`) and `date_time`. Its counterpart, `meeting.sharing_ended`, fires when screen sharing ends and has the same two-field `participant` but no `sharing_details`, so its object gives no time to place on this timeline.

**11:05:00Z: `meeting.ended`.** The meeting is over. This sample holds `id`, `uuid`, `host_id`, `topic`, `start_time`, `end_time` and `duration`, and the `duration` is 65.